**Q: I found "anyone can read its repository" in `main.log`. I gave the marketplace entry a credential, so surely Claude Desktop treats it as private?**

A credential on the entry doesn't make the repository private. Claude Desktop on 3P writes that message when a plugin marketplace entry has a credential but the git repository behind it is public.

While `main.log` has this message for an unpinned git marketplace, Claude Desktop installs nothing and updates nothing from it automatically. An unpinned marketplace is one whose entry has no pin.

Your users aren't locked out in the meantime. The plugins already on their devices stay in place, and users can still install and update plugins from the marketplace themselves. Only the automatic installation and automatic updates stop.